**I figured JSON output is mechanical work, so thinking should be off. Any catch if the request also has my weather tool?**

Yes, there is one. With thinking off, Claude Haiku 5.5 can skip a tool call that it needs when the output is JSON. In your case, the weather tool might not be called even though the answer depends on it.

For Claude API requests that combine JSON output with tools you define yourself, use adaptive thinking. Either omit the `thinking` parameter or send it explicitly:

```json
{
  "model": "claude-haiku-5-5",
  "thinking": {"type": "adaptive"}
}
```

If the request currently has `{"type": "disabled"}`, that is the value to remove or replace.